Primary Owner is a role in a Claude Team or Enterprise organization, and each organization has only one. It usually belongs to whoever set up the account. The Primary Owner can do everything an Owner can do, such as changing organization settings, and has one further ability: running an organization-wide data export.